**`ClaudeAgentOptions` for a workflow-enabled agent**

`ClaudeAgentOptions` configures an agent in the Python Agent SDK. The Claude Cookbook example on Claude Code dynamic workflows, published July 22, 2026, builds it as shown below, with `"Workflow"` in the tool allowlist next to five file tools. `WORKSPACE` holds the working directory and `MODEL` holds the session's model. Subagents spawned by the workflow run in `acceptEdits` mode and inherit the allowlist.

```python
ClaudeAgentOptions(
    cwd=str(WORKSPACE),
    model=MODEL,
    allowed_tools=["Read", "Write", "Edit", "Glob", "Grep", "Workflow"],
    permission_mode="acceptEdits",
    max_turns=40,
    setting_sources=[],
)
```